**Q: I juggle a work login and a personal one in Claude Code. When I resume a conversation under the other login, a prompt stops me. What are my choices, and can I silence it?**

Claude Code 2.1.339 (December 7, 2026) added that terminal prompt, which appears before a conversation continues on a different account or organization than it started on. You can exit, change login, or continue in a copy. The same release added two ways to stop seeing the "This session belongs to another account" dialog: pick its "don't ask again" choice, or turn the dialog off with:

```
CLAUDE_CODE_DISABLE_ACCOUNT_DIALOG=1
```